**Building an incident timeline: I see the Inference hooks trip event, then silence, and nothing saying when it recovered. Is the feed dropping data?**

That pattern is expected. In Inference hooks for Claude Enterprise, the circuit breaker stops enforcement after sustained failures attributable to your AI security server. While it is tripped, no per-request Inference hooks activities are recorded in the Activity Feed. The single `inference_hooks_circuit_breaker_tripped` activity, which requires the Compliance API to be enabled, is the feed's record of that window.

The missing recovery entry is normal too. When the breaker resets on its own, after your server returns a valid verdict to Anthropic's background test request, that automatic recovery isn't recorded in any mode.